**A teammate told me the C# Anthropic.Bedrock package has nothing for the Organization API. He last looked in July 2026. Is that still true?**

No, his information is out of date. Version 0.13.0 of the Anthropic C# SDK's Anthropic.Bedrock package, released on 2026-08-26, added support for Organization API endpoints. The release from July 2026 was 0.11.0 (2026-07-16), which came before that addition, and so did 0.12.0 (2026-08-19). That explains why he found nothing at the time. If your project needs the Organization API endpoints, confirm that it references Anthropic.Bedrock 0.13.0 or a later version.